# Comparison: Claude for M365 diagnostics by sign-in type

A Claude for M365 user signs in either with a Claude account or through a third-party platform deployment, such as one that uses a Bedrock or Vertex AI sign-in. Several diagnostic flows differ between the two.

**Traces, logs, and metrics to Anthropic.** The common content is counts, durations, error types, the failed Office API call, the model, request IDs, built-in tool names, the Office app and platform, and a session ID. Traces carry the Office version too. The organization ID is added to traces with a Claude account sign-in.

**Traces to `api.anthropic.com`.** This extra flow belongs to Claude account sign-ins. The add-in can send a version of its traces with fewer fields, in requests bearing the user's Claude account token, so the account is identified. Three conditions must all hold: the organization's settings have loaded, they name no custom collector, and Anthropic's records show that the organization is not HIPAA-regulated. Claude for Government does not send these traces.

**Crash log records.** For Claude accounts, a record is sent only after the organization's settings load and only if they allow third-party analytics. For third-party platforms, it is sent except when the add-in is managed from the Enterprise Admin Console. The record never includes the error text.

**Sentry error reports on third-party platforms.** Once the user's sign-in has loaded, a report holds nothing beyond the error type, the code location, the add-in version, the Office app with platform and version, the sign-in type, and the failed built-in tool's name. A report sent sooner, from the sign-in page for instance, also has other failure details, contacted hosts, visited add-in pages, and the browser's user agent string.